**Q: What kinds of rights does the privacy-legal dsar-response skill sort a request into?**

Step 1 of the dsar-response skill in anthropics/claude-for-legal has Claude identify which right the data subject is invoking. It lists these common categories:

- **Access:** a copy of the person's data plus information about processing.
- **Deletion / erasure:** removing the data, subject to exemptions.
- **Portability:** the data in machine-readable format.
- **Correction / rectification:** fixing inaccurate data.
- **Objection:** stopping a particular processing, often marketing.
- **Restriction:** pausing processing pending a dispute.
- **Opt-out of sale/share or automated decision-making:** rights that are specific to a regime.

Objection and restriction are separate categories: the first stops one kind of processing, while the second pauses processing until a dispute is dealt with.